`ANTHROPIC_AUTH_TOKEN` can hold an operator service account's access token for a cURL call to the Claude API, such as the customer status check in Claude Platform OAuth (beta). The cURL command reads it in the authorization header:

```bash
-H "authorization: Bearer $ANTHROPIC_AUTH_TOKEN"
```

Set this environment variable only in the place where cURL runs. If the Anthropic SDK or CLI sees it, they use its value in place of Workload Identity Federation.